An administrator capped effort low on the interns' role, yet one intern who also belongs to a data team can pick a higher level and extra models. He also tried to remove Haiku from the role and couldn't.

Both outcomes follow the model access rules for custom roles on Claude Enterprise plans. Across a member's roles, model access is additive, and effort limits take the highest cap that any role allows, so the data team's role lifts the intern's limits. Haiku models are always available and can't be disabled.

The organization-level model setting is the ceiling over all of this: no role can grant a model that is disabled at the organization level. To tighten the intern's access, the administrator checks the Models tab of every role her groups give her, since a strict cap on one role doesn't lower a higher cap on another.